Seven build files in a smart-home company's monorepo pull in an Anthropic library for Amazon Bedrock, one for each team's language. A release engineer preparing the move to Claude Platform on AWS, the Anthropic-operated platform billed through AWS Marketplace, wants one pull request that updates the dependencies.

Five of the seven files need a different SDK package:

| Language | Bedrock | Claude Platform on AWS |
| --- | --- | --- |
| Python | `anthropic[bedrock]` | `anthropic[aws]` |
| TypeScript | `@anthropic-ai/bedrock-sdk` | `@anthropic-ai/aws-sdk` |
| C# | `Anthropic.Bedrock` | `Anthropic.Aws` |
| Java | `com.anthropic:anthropic-java-bedrock` | `com.anthropic:anthropic-java-aws` |
| Rust | `anthropic --features bedrock` | `anthropic --features aws` |

The other two keep their package names. PHP uses `anthropic-ai/sdk` and Ruby uses `anthropic` on both platforms. A matching name does not finish the job for those teams, since Claude Platform on AWS uses a platform-specific SDK client, which is in beta.